**Selecting a connector version alongside other betas**

An application may already send beta names for other Claude API features when it begins connecting to remote Model Context Protocol (MCP) servers through the Messages API. Those names stay in place, and the application adds a single name for the MCP connector (beta). That name determines which connector version runs, and the platform in use has to accept it. The candidates are easy to recognize, because every one of them starts with `mcp-client`, as in `mcp-client-2026-09-15`.